The infrastructure lead at a warehouse-inventory startup runs the company's systems on a large cloud provider. His founders have credits from Anthropic's program for early-stage companies, and he asks whether those credits can offset Claude usage billed through that cloud account.

They can't. Claude Startups credits apply to the first-party Claude API through Claude Console, meaning the API that Anthropic offers directly. They can't be used on AWS, Google Cloud, Azure, or other third-party platforms. The restriction is wider than the three named clouds, since it covers other third-party platforms as well. If he wants the Claude Startups credits to pay for the company's usage, that usage has to go through the first-party Claude API via Claude Console.